**A coding assistant that remembers project conventions**

Suppose a team wants its Claude-based assistant to recall, in next week's conversation, the naming rules agreed on today. That calls for storage that survives the end of a session, and the Claude API supplies it through the memory tool, which reads and writes files under `/memories`. Naming rules are suitable content. The project's database password, API keys and access tokens are not, because secrets never belong in memory files. Wherever user data to be saved includes personally identifiable information, privacy regulations (GDPR, CCPA) have to be checked first.